While porting a meeting listener for a podcast studio, Imani has computed her signature and now wonders when to send it: right away, or after Zoom speaks first?

The Zoom plugin's RTMS (Real-Time Media Streams) bot example sends it right away. As soon as the signaling WebSocket fires its `open` event, the bot generates the timestamp and HMAC-SHA256 signature and sends the handshake as a JSON message with three fields: `type` set to `'handshake'`, `timestamp` and `signature`. It does not wait for an incoming message before sending, because the reply it listens for, `handshake_response`, answers this handshake. Inside the `ws.on('open', ...)` handler the send looks like this:

```javascript
ws.send(JSON.stringify({
    type: 'handshake',
    timestamp,
    signature
}));
```

The session key goes into the signed string `${timestamp}:${sessionKey}` and is not a field of the message itself.